**`/tags` in Claude Code**

`/tags [tag=value ...|clear]` lets you choose up to five of your admin's tags for the current Claude Code session's usage reports. Running `/tags` alone opens a list to pick from. It is available on Enterprise plans, depending on your organization's data and compliance setup, and it is not available in cloud sessions. Requirements: Claude Code v2.1.345 or later, a claude.ai sign-in, feature-flag fetching, and a tag with predefined values that is set to **Optional** or **Required** for **Chats and sessions**.